Claude Code v2.1.239 marks a change in how the failed Remote Control availability check for an account is worded. From that version on, the message is "Remote Control isn't enabled for this account". Earlier versions said "Remote Control is not yet enabled for your account". If you see that older text, your Claude Code predates v2.1.239, so update it, and refresh cached entitlements with `claude auth logout` and `claude auth login`. One caution applies to versions before 2.1.154, where the same older text can instead come from an environment variable that disables feature-flag evaluation.